"Like a teammate who'd read the repo, not a stranger pasting snippets" is how one go-to-market engineer described a coding tool that read his existing scripts before it wrote new ones. In his view, the tool was a better choice than buying more software, since a small team could move quickly with it and build lightweight tools suited to its own way of working. The engineer is OpusClip's Blake Umlauf, quoted in Anthropic's case study, and the tool is Claude Code.